An internal tool at a game studio has a button labeled "Show workspace files." The backend already set up an agent for the project and holds its session. The developer now needs the button click to give that agent something to do.

With Claude Managed Agents (beta), work in an existing session starts when a `user.message` event is sent to it. A session is an agent instance within an environment, and events drive what it executes. The Python SDK method takes the session ID first, followed by a list of events. The message's `content` is a list too, here holding a single text block:

```python
client.beta.sessions.events.send(
    session.id,
    events=[
        {
            "type": "user.message",
            "content": [
                {"type": "text", "text": "List the files in the working directory."}
            ],
        },
    ],
)
```

To display the agent's reply in the tool, the backend can stream responses through the session event stream.